**Q: I already have `anthropic-java-bedrock` in my build for `bedrock-runtime`. Surely the `bedrock-mantle` endpoint needs a second Bedrock dependency?**

It doesn't. The Anthropic Java SDK ships both Amazon Bedrock backends in the one artifact, `com.anthropic:anthropic-java-bedrock`. What changes with the endpoint is the class that you hand to the client. `BedrockBackend` is for the `InvokeModel` API on the `bedrock-runtime` endpoint, and `BedrockMantleBackend` is for the `bedrock-mantle` endpoint. Either class can be created with `fromEnv()` or with `builder()`.

A client for `bedrock-mantle` looks like this:

```java
AnthropicClient client = AnthropicOkHttpClient.builder()
    .backend(BedrockMantleBackend.fromEnv())
    .build();
```

Passing `BedrockBackend.fromEnv()` in the same place gives you a `bedrock-runtime` client.